**Booking an afternoon for the Keycloak work. What should I collect from other teams first?**

*I administer Keycloak and was asked to make it accept the workload authorization grants that our self-hosted Claude Managed Agents deployment signs.*

Four things need to be in place:

* Keycloak is served at an `https` URL with no redirect.
* The clocks on Keycloak and on the deployment's servers differ by less than 30 seconds.
* You have the deployment's issuer URL and its key set file.
* You have the MCP server's exact URL and its scope names.

Verify the clocks rather than assuming they agree. When you test later, a call that should succeed but gets an `answer` of `invalid_client` or `invalid_grant` can be caused by them.